**Q: We trace our Go service with OpenTelemetry. When a Claude request ends in a refusal, can we see what kind it was from the trace?**

Yes, with a recent enough SDK. Version 2.22.0 of the Anthropic Go SDK (anthropic-sdk-go), released 2026-12-14, added the refusal category to the client's OpenTelemetry spans. A span is the record of one operation within a trace, and the refusal category identifies what kind of refusal occurred.

This was a change to the SDK client, so the version that your service depends on decides whether you get it. If the category is missing from your spans, confirm that the dependency is at 2.22.0 or later.